Order matters in a fix that a podcast platform's developer keeps getting backwards. Claude refused a teammate's Slack reply, so the developer restarted the session, watched it get refused again, and only afterward thought about the reply itself.

Claude in Slack here is Claude Tag, and the refusal is a deny verdict from the AI security server that the Claude Enterprise organization connected through Inference hooks. A restarted session rereads the messages still in Slack, so the denied text comes back with it.

Step one belongs to the user who posted the text: edit the denied message, or delete it if it is a reply. Step two is to send this on its own:

```
@Claude !restart
```

It goes where Claude was answering, either in that thread or at the channel's top level.